`errors.jsonl` is the errors sidecar of a Claude app eval, a file that can hold harness failures, meaning attempts that broke before producing a scorable output. Graded outcomes such as refusals go elsewhere: their failure class is recorded in `grade` or in the row's `meta`. A harness failure must not occupy the `(case, rep)` slot (test case plus repetition) in `results.jsonl`, or resume will never re-run it.